Reaching the native C++ Zoom Video SDK from a C# desktop app on Windows takes a C++/CLI wrapper, a bridge between native and managed code. One wrapper serves both .NET UI frameworks: whatever was built for WinForms is reused unchanged in its role by WPF. What WPF adds is extra handling specific to that framework. The Zoom plugin in Anthropic's knowledge-work-plugins repository describes this arrangement as Option 3, "WPF (C# + C++/CLI Wrapper)", in its Video SDK Windows UI Integration Guide.